**Two error policies side by side: failed sends and failed streams**

A long-running Python client for Claude Managed Agents talks to a session in two directions. It sends events with `sessions.events.send` and reads them with `sessions.events.stream`. Anthropic's reference custom tool loop (Python 3.11 or later, `anthropic` 2.19.0 or later, `beta.sessions` namespace) catches `APIError` on both paths and computes the status the same way:

```python
status = getattr(error, "status_code", None) or 500
```

An error without a status code is therefore handled as a 500. What follows differs by path.

| Status | Failed send | Failed stream |
|---|---|---|
| 401, 403 | raise | raise |
| 408, 409, 429 | retry every 10 seconds | reconnect after 1 second |
| other 4xx | drop the event | raise |
| 5xx or no status code | retry every 10 seconds | reconnect after 1 second |
| 200 (error event inside the stream) | not applicable | reconnect after 1 second |

A send is dropped on any status below 500 that is not listed for raising or retrying, because repeating the request cannot change the answer. An archived session is one example. The loop prints the refusal and carries on.

The stream rule is narrower than "any status under 500". It raises only when `400 <= status < 500` and the status is not 408, 409 or 429. That lower bound matters because an error event delivered inside an open stream carries status 200 and should lead to a reconnect.

Reconnecting is safe because each connection starts fresh. The loop first checks `sessions.retrieve(session.id).status` and exits if it is `"terminated"`. Otherwise it empties its seen event IDs, calls and states and reconstructs them from the whole event history, so an event that the broken stream never delivered is still picked up.